Matching a Docker Compose deployment of an MCP tunnel in Claude Enterprise to its certificate authority (CA) under **Certificates** on the tunnel's page starts in the deployment directory. If you added hosts, work on the first host. For release 3.0.0 or later, when the install doesn't use your own server certificate, the SHA-256 fingerprint comes from this pipeline:

```bash
sudo cat data/ca.crt | openssl x509 -noout -fingerprint -sha256 | cut -d= -f2 | tr -d : | tr A-F a-f
```

The file that `sudo cat` feeds to `openssl` is `data/ca.crt`.